# Skill, custom agent or subagent request? A Claude Code comparison

Three Claude Code features are easy to confuse because all of them change how work gets done. They answer different needs.

| Need | Feature | How it is set up |
| --- | --- | --- |
| Repeat a workflow | Skill | `.claude/skills/<name>/SKILL.md` |
| Change the main conversation's system prompt | Custom agent | `claude --agent <name>` or `"agent"` in `settings.json` |
| Put more compute on one request | Subagents at runtime | Append "use subagents" |

**A skill suits repetition.** The Claude Code team's rule is that a task done more than once a day should be turned into a skill, checked in and shared with the team. A repository that still uses `.claude/commands/` keeps working, but that path is legacy and skills are recommended.

**A custom agent suits a different system prompt.** You define the agent in `.claude/agents`, then select it as the default agent for the main conversation. On the command line, both `claude --agent <name>` and `claude --agent=<name>` appear. The other route is to add `"agent"` to `settings.json`.

**A subagent request suits a single hard or sprawling job.** Adding the words "use subagents" to the end of a request tells Claude to throw more compute at the problem. Handing individual tasks to subagents has a second benefit, because the main agent's context window stays clean and focused.

As an illustration, a daily cleanup routine belongs in a skill, a session that should behave as a dedicated reviewer calls for `--agent`, and a large one-time investigation is a candidate for "use subagents".